**Q: A member's spend limit got bumped automatically. When Anthropic undoes that, what does the limit go back to, and can I see it in Terraform?**

You can. In the Anthropic Terraform provider (public beta), the `anthropic_beta_spend_limit` resource has a read-only `auto_raise` attribute, which is `null` when the limit has no automatic raise. Only a Claude Enterprise member's per-user limit can have one. Inside it, the read-only `auto_raise.reverts_to` attribute describes what the revert does, and it has two nested variants, both read-only. The `amount` variant means the revert restores the member's earlier per-user amount. The `inherited` variant means the revert removes this limit so that an inherited one applies again. Anthropic performs the revert some time after the raise's `expires_at`.